**A conversation about attestation comments on a HIPAA-ready Enterprise plan**

Two administrators were looking at the Security posture page in claude.ai, where attestations record how an organization stands on security controls. Their organization had moved to a HIPAA-ready Enterprise plan some time after its first attestations were made.

"There used to be a box for a written answer when I attested," Lena said. "That answer was saved as the comment. Now I get no box and no question."

"That is how the page looks when an organization cannot save comments," Idris said. "Some data-handling settings can cause it, and our plan's settings are an example. On this plan the attestation's fields, like the control and its value, are stored, but comments usually cannot be saved."

"We also use customer-managed encryption keys. Doesn't CMEK bring the box back?"

"No. A setting that blocks comments applies even with CMEK or zero data retention for Claude Code."

"So the comments I wrote earlier are gone?"

"A comment saved before the settings applied is still stored. The page hides it. In fact, any comment that did get saved on this plan is stored."

Lena mentioned that her attempt to attest again to an older control had not saved. Idris said the page usually refuses that save to protect a hidden comment.

"Then I could clear it and start over."

"Clearing deletes the hidden comment," he said. "Attesting again can delete it as well, if the save isn't refused. Any attestation from before the settings applied might have one. If we might need the text, we contact our Anthropic account team first."